With the certificates back in a freshly rebuilt folder, the volunteer developer of a food bank's donation-intake assistant is ready to close the ticket. A new connect token was issued along the way, and the services haven't been recreated.

Two steps remain in a no-backup rebuild of `data/` for a Claude Enterprise MCP tunnel on Docker Compose.

First, create both containers again, after setup passes or after the certificate copy is done. Skip this step if the procedure for switching to a certificate authority (CA) that setup added already recreated them.

Second, deal with the replaced credential. If the connect token is new, have an Owner revoke the old token. An Owner or Primary Owner opens the tunnel's page from **Organization settings > Tunnels** in claude.ai. The step applies here because the token changed; had the developer stored the same token again, no revocation would be called for.